**Where additional workspaces go in the CMEK condition block**

Several Claude workspaces can share a workspace-limited AWS KMS customer-managed encryption key (CMEK), with all their compartment IDs in one array of the `AllowAnthropicCMEKCrypto` statement. The organization ID has its own array and a different operator:

```json
"StringEquals": {
  "kms:EncryptionContext:anthropic:org_uuid": ["<ORGANIZATION_UUID>"]
},
"StringEqualsIfExists": {
  "kms:EncryptionContext:anthropic:compartment_uuid": ["<COMPARTMENT_UUID>"]
}
```

So the Anthropic organization is matched by `StringEquals` on `kms:EncryptionContext:anthropic:org_uuid`, and the list that grows with each workspace is `kms:EncryptionContext:anthropic:compartment_uuid`, matched by `StringEqualsIfExists`.